Deciding where his small team should spend next month, a startup founder asks Claude a blunt question about a campaign aimed at people who recently changed jobs: "is this play worth it". In Common Room a play is a segment, and the founder hopes for a one-word verdict.

The roi-attribution skill in the partner-built Common Room plugin tells Claude not to give a yes or no, because the analysis has no control group. Claude instead says whether the evidence is thin or strong and names what would firm it up. The skill lists three examples: contact-level matches, where a person the rep acted on is found on the opportunity itself; a second month of results; and a comparable play to set beside this one.